**Q: We're taking the fraud-detection skill from anthropics/healthcare into production. I figured we could keep the OpenSanctions feed for state Medicaid exclusions, since it's already wired in. Is that fine?**

No, the skill's REFERENCE-DATA.md advises against it. The OpenSanctions feed of state Medicaid sanction and termination lists carries a CC-BY-NC license, meaning non-commercial use. For production, the document says to get the underlying state lists directly from each state's OIG or Medicaid Integrity page. To find those pages, it points to an index of exclusion sources that ProviderTrust maintains at https://www.providertrust.com/exclusion-sources/. These state lists are the data that detector D3 uses.